**How do I get `ant apply` to show everything in the plan, including stuff that isn't changing?**

Pass `--verbose`, or its short form `-v`. The plan is the preview that the `ant` CLI's `ant apply` prints of the changes to your Claude API resources, and this flag adds two things to it: the resources that are unchanged, and the full values of fields.

```bash
ant apply --verbose
ant apply -v
```

The two lines above are equivalent. To look without changing anything, add `--dry-run`, which prints the plan and exits without applying or writing the `claude-lock.json` lockfile.